**Can I keep my Anthropic organization ID out of `main.tf` and still get the wrong-org check?** *Hardcoding it feels clumsy.*

You can. Declare a variable and pass it to the provider block of the Anthropic Terraform provider (beta):

```hcl
variable "organization_id" {
  type = string
}

provider "anthropic" {
  organization_id = var.organization_id
}
```

Then supply the value from your shell, replacing the zeros with your own ID:

```bash
export TF_VAR_organization_id="00000000-0000-0000-0000-000000000000"
```

The ID has the shape of a UUID. It appears on the Organization settings page in the Claude Console, and `ant auth status` prints it too. With this block in place, every plan verifies that your credentials belong to that organization, and the provider refuses to continue when they belong to another one.